**New here. If I close Claude Code, is the conversation gone, or can I pick it back up later?**

You can pick it back up. Claude Code 0.2.93, released on April 30, 2025, added two commands for resuming conversations from where you left off:

```bash
claude --continue
claude --resume
```

That release also gave Claude access to a Todo list, which helped it stay on track and be more organized.

One condition appeared two days later. Version 0.2.100 (May 2, 2025) made db (database) storage optional, and when db support was missing, both `--continue` and `--resume` were disabled. On that version, missing db support was the thing to check if the two flags were unavailable.